**Q: I assumed Amira brought in a language model because it struggled to teach kids to recognize words. Was that the gap?**

A: No. Anthropic's case study says Amira Learning's AI reading tutor, Amira, had excelled for years at teaching foundational word recognition skills. The room for improvement was in instruction and tutoring on comprehension, meaning understanding meaning, making inferences and connecting ideas, and in knowledge building through reading. Ran Liu, Chief AI Scientist at Amira, described the turning point this way: "When LLMs emerged, we saw an opportunity to expand our AI capabilities to teach reading comprehension in a dynamic and natural way, just like an expert human tutor would." LLMs are large language models, and Amira went on to use Claude for this work.